Suppose you want Terraform to create a workspace on Claude Platform on AWS and then manage resources in it. Split the work across two configurations. The later one points its Anthropic provider block at the new workspace by ID through `workspace_id`. The earlier one, applied first, produces that workspace in the region its own provider block names in `aws_region`, using the `anthropic_workspace` resource.

```hcl
# Second configuration
variable "new_workspace_id" {
  type = string # ID of the workspace the first configuration created
}

provider "anthropic" {
  platform       = "aws"
  aws_region     = "us-west-2"
  aws_account_id = "123456789012"
  workspace_id   = var.new_workspace_id
}
```